**Migration notes: taking a fallback credit integration from the Claude API to Amazon Bedrock**

Teams that retry refused requests on a second Claude model often rely on fallback credit, which supplies a token so that the retry pays cache read prices for what the refused request read from cache. These notes cover what to recheck when moving that logic to Amazon Bedrock.

**Availability.** The feature is in beta on the Claude API and on Amazon Bedrock, including bedrock-runtime. The same beta status holds for Claude Platform on AWS, Microsoft Foundry and both the Anthropic managed and Google managed forms of Claude Models on Google Cloud.

**What the token is tied to.** Amazon Bedrock has no workspaces, so the token is bound to your caller identity. The Google managed offering shares this rule. Check which identity your retry code runs under.

**Models.** The supported list, by family:

- Sonnet: `claude-sonnet-5-5`, `claude-sonnet-5-6`
- Opus: `claude-opus-5`, `claude-opus-5-5`, `claude-opus-5-6`
- Mythos: `claude-mythos-5-1`, `claude-mythos-5-2`
- Fable: `claude-fable-5`, `claude-fable-5-1`, `claude-fable-5-2`

**The beta on first attempts.** When rewriting the client, verify that `fallback-credit-2026-07-01` still accompanies the initial request. A request sent without the beta yields a refusal with no token, and none can be fetched later.

**Continuation logic.** Keep any code that returns the refused request's partial response in the retry. The fallback model then has only the rest of the answer to write, and server tools that already finished aren't charged again. Budget for the partial text itself, which is billed as normal input.